One free afternoon is all a hobby developer has to learn prompting for her beekeeping advice app, which will run on Claude Haiku 5.5. She wants to know what to read first.

Anthropic recommends starting with the model's own page, in her case Prompting Claude Haiku 5.5. A model page shows where that single model behaves differently and what to change in a prompt. The general techniques in the prompting best practices guide come second:

- general principles
- output and formatting
- tool use
- thinking
- agentic systems
- capability-specific tips

A third part, migration considerations, explains what to change in prompts written for earlier model generations. Her prompt is new, so that part matters less today. It would matter if she reused a prompt that was written for an older model.